**The Valuation Analysis document from initiating-coverage Task 3**

`[Company]_Valuation_Analysis_[Date].md` is the written deliverable of Task 3 in the initiating-coverage skill (anthropics/financial-services). It runs 4-6 pages and contains:

- an executive summary with the price target
- discounted cash flow (DCF) analysis with a sensitivity table (1 page)
- comparable companies analysis with a statistical summary (1 page)
- precedent transactions, if applicable (0.5 page)
- a valuation summary and football field, the chart of value ranges by method (0.5 page)
- the investment recommendation (1 page)
- key catalysts and risks (1 page)